# Onboarding Memo: Streaming Failures in Our Multi-Language Claude API Services

To engineers joining the chat platform team: our services stream Claude API responses through Anthropic's SDKs in several languages, all on the latest SDK versions. When you write a handler, first ask whether the stream had started.

**Before the start.** The request fails like any non-streaming call. Branches for an error code (a specific label such as `enforced_spend_limit_reached`), for an HTTP status or for a connection failure behave as usual, so reuse them.

**After the start.** The API has committed to HTTP 200 and can no longer answer with an error status. It sends an *error event* in the stream, and the SDK won't retry the request. Each language raises one type for all error events, regardless of cause, and offers one accessor for the error code, which an event may or may not have:

- The TypeScript gateway catches `APIError` and reads `errorCode`.
- The Java worker catches `SseException` and calls `errorCode().orElse(null)`.
- The C# desktop backend catches `AnthropicSseException` and reads `ErrorCode`.
- The PHP site catches `APIStatusException` and calls `getErrorCode()`.
- The Go proxy receives `*anthropic.Error` and calls `ErrorCode()`.
- The Rust service matches `StreamError::Event` and calls `error_code()`.
- The Python scripts catch `APIStatusError` and read `error_code`.

The status on these errors is the stream's 200 or is missing, so don't branch on it. Check `error.type`, for instance for `overloaded_error`, or compare the error code with the one that you want to handle. A streaming handler in review should show both paths: the ordinary branches for failures before the stream, and a branch on the type listed above for error events.